An in-house user who calls a workspace command while workspaces are disabled is meant to get an explanation, since being off is the normal state for a practice with one client. The message says that matter workspaces are off, that the plugin works from practice-level context automatically, and that multi-client users should run `/privacy-legal:cold-start-interview --redo` and choose a private-practice setting. These are Claude's instructions, including the words "Don't error", for the case where `Enabled` is `✗` under `## Matter workspaces`, in the matter-workspace skill of the privacy-legal plugin in Anthropic's claude-for-legal repository.